**Q: I've been in ops a long time, and my week is mostly risk registers, audit dates and budgets. Does Anthropic's Operations plugin have built-in knowledge for any of that?**

Each of those maps to a skill in the Operations plugin, found in the anthropics/knowledge-work-plugins repository. Skills are domain knowledge that Claude draws on automatically when relevant.

Risk registers fall under `risk-assessment`, which covers identifying, assessing and mitigating operational risks, including impact analysis and controls. Audits belong to `compliance-tracking`, which tracks compliance requirements: audits, certifications, regulatory deadlines and policy adherence. Budget sits in `resource-planning`, which plans and optimizes resource allocation across capacity, utilization, forecasting and budget.